**Q: We're on `"merge"` in Claude Code. I added a model to `availableModels` in a lower-priority managed source, expecting it to be appended like allow rules are. It wasn't. Bug?**

That is expected if a higher source also sets the key. Under `managedSourcesBehavior: "merge"` (Claude Code v2.1.242 or later), restriction allowlists are taken whole from the highest source that sets them, and entries from lower sources aren't added.

The complete set of keys handled this way is `availableModels`, `allowedMcpServers`, `allowedProviders`, `strictKnownMarketplaces`, `allowedChannelPlugins` and the `fallbackModel` chain. To add your model, edit the list in the highest source that sets `availableModels`.

`allowedProviders`, which limits the API providers a machine may use, has one further condition: after this rule is applied, the machine's own list still limits the result.